**How much RAM and disk does the agent get? I'm sizing a job that unpacks a 12 GB archive in a Claude Managed Agents cloud sandbox.**

That archive is larger than the sandbox's disk. A cloud sandbox in Claude Managed Agents (beta) offers up to 10 GB of disk space and up to 8 GB of memory, so 12 GB will not fit at once, and the job needs to handle less data at a time.

The container runs Ubuntu 24.04 LTS on the x86_64 (amd64) architecture, which is worth checking against any native binaries the job uses. These figures are for `cloud` environments on Anthropic-managed infrastructure. They do not apply to self-hosted sandboxes, which run on your own infrastructure.